**Mounted identity tokens and cloud metadata servers in Linked billing sandboxes**

A mounted identity token and access to a cloud metadata server are both kept out of any sandbox where an agent works for one Linked billing customer (Claude Platform OAuth, beta). Removing them keeps the sandbox from getting a JWT that matches your app's client authentication or one of your federation rules. Code that held such a JWT could authenticate as your app or as one of your service accounts, when the sandbox is meant to hold only that customer's OAuth access token.